**Q: I've had a Claude Code status line script running for ages. The input must be the same in Claude Desktop, so I can drop it straight in, right?**

Review it first, because the inputs differ. Claude Code's status line always sends `cost`, among many other fields. Claude Desktop on third-party (3P) sends its status line program only the session ID, model, and cost fields shown here:

```json
{"session_id":"local_1f0c2a9e-7b3d-4c58-9a16-5e2d8b40c7f3","model":{"id":"claude-sonnet-5","display_name":"Claude Sonnet 5"},"cost":{"total_cost_usd":1.24}}
```

A field with no value is left out, so `cost` can be absent, for example when `inferenceModelPricingEnabled` is off. Look for two things in your script: whether it reads fields other than these, and whether it falls back to 0 when `cost` is missing. A missing `cost` shouldn't be displayed as $0.

The amounts may not match either. Claude Desktop's sum can differ from Claude Code's total, for example after `/clear`.